A student writing his first agent wants a console trace of each reply. He printed the same attribute for every piece of the response, which suits the written answer but not the reasoning or the lookup requests.

Content blocks in a Claude API response hold their data in different fields, so inspection code branches on `block.type`. A `thinking` block keeps its reasoning in `block.thinking`, a `text` block keeps its prose in `block.text`, and a `tool_use` block, which is a request to run a tool, has `block.name` and `block.input`. With the Anthropic Python SDK and Claude Sonnet 5.5:

```python
for block in response.content:
    if block.type == "thinking":
        print(f"Thinking content: {block.thinking[:150]}...")
    elif block.type == "text":
        print(f"Text content: {block.text}")
    elif block.type == "tool_use":
        print(f"Tool: {block.name}")
        print(f"Tool input: {block.input}")
```

For readable reasoning on Claude Sonnet 5.5, the request needs `thinking={"type": "adaptive", "display": "summarized"}`, because the default `"omitted"` returns empty thinking text.